WAVE_DEEP is the cap on questions per round once the math-proof plugin's siege skill escalates. Escalation applies from round ESC_ROUND on, provided no complete proof or disproof is in hand. A round may then hold up to WAVE_DEEP questions, which go to higher-effort workers. All but at most two of those questions aim at the one statement still missing from the proof.